The product descriptions that Dele's furniture shop gets from Claude vary widely. His request is a single loose paragraph in which instructions, catalog data and style wishes run together, and he keeps adding sentences in the hope that one will help.

Dele would be well served by the "Prompt engineering techniques" module of the Claude Academy course "Claude with Google Cloud's Vertex AI". A prompt is the text that he sends to Claude, and the module teaches four techniques for writing one. After an opening lesson titled "Prompt engineering", the lessons are "Being clear and direct", "Being specific", "Structure with XML tags" and "Providing examples". He can revise his paragraph after each lesson, applying one technique at a time. This is the third module, placed right after Prompt evaluation, and it closes with the "Quiz on prompt engineering techniques".